Step 5 of the study-plan skill in Anthropic's claude-for-legal Law Student plugin is a confirmation before saving. The skill tells Claude to summarize the plan in prose rather than raw YAML, ask whether it is too ambitious, too light or missing a subject, adjust to the reply, and only then write the file. The first two weeks are scheduled day by day. Later time is allocated by week and filled in as the student completes sessions, so the plan adapts to real progress.